**Long and no-expiry webhook TTLs (MCP Events extension)**

A long or no-expiry TTL (time to live) places a firm obligation on the server in SEP-3415, the Model Context Protocol Events extension (created 2026-10-05, Final). An MCP server that grants such a lifetime to a webhook subscription MUST retain that subscription for as long as it granted, and this holds across server restarts as well.